**Which CSP list do my WebSocket and my fonts go in?**

*My MCP App for Claude opens a WebSocket for live updates, calls a REST endpoint, and pulls fonts and a web worker from a CDN. There seem to be separate lists, and I keep second-guessing which is which.*

Sort the origins by how the app uses them. In `_meta.ui.csp`, the content security policy declaration for an MCP App's `ui://` resource, `connectDomains` lists origins that the app reaches with `fetch`, `XMLHttpRequest`, or a WebSocket. Your REST endpoint and WebSocket server belong there.

`resourceDomains` lists origins that the app loads scripts, styles, images, fonts, media, and web workers from, so your CDN belongs there.

```json
{
  "_meta": {
    "ui": {
      "csp": {
        "connectDomains": ["https://api.example.com", "wss://live.example.com"],
        "resourceDomains": ["https://cdn.example.com"]
      }
    }
  }
}
```